**In Ramp's Claude Code testing setup, doesn't an engineer still have to read each failed test and tell the AI what to fix?**

No. In the test automation workflow that Anthropic's customer story describes at Ramp, the financial operations platform, Claude Code handles that loop independently. It analyzes the test failures, makes the necessary code adjustments and reruns the tests until everything passes. The loop is possible because Ramp developed extensions that connect Claude Code to its testing frameworks through the command-line interface, piping inputs and outputs between the two. The aim of those extensions is to streamline the development-test loop, the repetitive cycle of writing code, creating tests and fixing errors.